**Decision guide: checking whether Citations fits a project**

Citations is an Anthropic API feature that makes Claude's answers point back to passages in documents supplied by the user. The four checks below use the details in Anthropic's announcement dated June 23, 2025, and its update a week later.

**Which platform does the project run on?** The announcement listed Citations as generally available on the Anthropic API and on Google Cloud's Vertex AI. A project on Amazon Bedrock is covered by the update dated June 30, 2025, which said the feature was now available there too.

**Which model does it use?** Anthropic named two at the time: the new Claude 3.5 Sonnet and Claude 3.5 Haiku.

**Does it need somewhere to store files?** Citations itself does not require file storage. It integrates with the Messages API, and Anthropic credits these two traits with giving the approach flexibility and ease of use.

**How will costs change?** The feature uses Anthropic's standard token-based pricing model, so the question divides into input and output. On the input side, a budget should allow for the possibility of extra tokens, because Citations may use additional input tokens to process the documents. On the output side, users do not pay for the tokens that return the quoted text itself. That exemption is stated for the quoted text specifically.